The `name` field is one of two required entries in the YAML frontmatter of `SKILL.md`, the file that defines an Agent Skill for Claude. Its value can run to a maximum of 64 characters, drawn only from lowercase letters, numbers and hyphens. XML tags are not allowed, and neither are the reserved words `anthropic` and `claude`. This line satisfies every rule:

```yaml
name: pdf-processing
```